**Q: `sources.enabled.slack_channel` on the Claude Tag channel resource: what's in it?**

One field. In the Anthropic Terraform provider's `anthropic_beta_claude_tag_slack_channel` resource, `sources.enabled` reports the settings level that `enabled` comes from, and its `slack_channel` level holds a single read-only String, `slack_channel_id`. That string is the channel's identifier, and it starts with `slch_`.

The `slack_channel` level looks the same under `sources.environment_id` and `sources.guest_policy`. The three full paths are:

```
sources.enabled.slack_channel.slack_channel_id
sources.environment_id.slack_channel.slack_channel_id
sources.guest_policy.slack_channel.slack_channel_id
```

Each of them is read-only and carries the `slch_` prefix. It is a different value from the `channel_id` that you write in the resource's `slack` attribute, which starts with `C` or `G`.